**I tried passing a session name to `claude --desktop --resume` and it didn't work. What's the right way to open an old Claude Code CLI session in Claude Desktop from the shell?**

The flag needs the session ID, which `/status` shows. A session name or a transcript path doesn't work in its place.

```bash
claude --desktop --resume <session-id>
```

Claude Code prints `Opening session <session-id> in Claude Desktop`, the session opens in the app, and the command exits. For the most recent conversation in the current directory, no ID is needed:

```bash
claude --desktop --continue
```

Both forms require a Claude subscription, and `--desktop` needs Claude Code v2.1.285 or later, with the same requirements as the `/desktop` command. Claude Code won't move a session that is open in another terminal or still running in the background.